A professor preparing to configure Anthropic's legal-clinic plugin for a law school clinic will be asked for the clinic handbook, filing guides, local court rules, intake form(s) and one scrubbed example file. These materials are known as the seed documents. Collecting them is a step of the cold-start-interview skill, the plugin's one-time setup interview in the claude-for-legal GitHub repository.